**When the content policy enforcement pattern fits**

The content policy enforcement cookbook in Anthropic's claude-cookbooks repository presents a three-part pattern: Claude compiles a written policy into rules, Claude extracts typed fields from each submission, and a plain-Python rule engine decides the verdict. Its README names four conditions under which the pattern fits. The policy is your own and changes often. Verdicts have to be explained to submitters or auditors. The same content gets re-checked across placements or policy versions. And the people who own the policy aren't engineers.